An interactive fiction platform lets players type anything into a story that Claude narrates. Now and then Claude declines to continue. The developer has been scanning replies for phrases such as "I can't help with that" and guessing at the cause, in order to count declines by topic on a dashboard.

The Messages API reports this in structured fields. A refusal response has `stop_reason: "refusal"`, and it also includes a `stop_details` object that identifies the policy category that triggered the refusal. This holds on every model.

In the Anthropic Python SDK, the check replaces the phrase matching:

```python
import anthropic

message = anthropic.Anthropic().messages.create(
    model="claude-opus-5-6",
    max_tokens=1024,
    messages=[{"role": "user", "content": "Continue the story."}],
)
if message.stop_reason == "refusal":
    print(message.stop_details)
```

The dashboard can group declines by the policy category in `stop_details`, and the logic stays the same if the platform switches models.